Roughly $40 in API credits is what it takes to execute every cell of the Claude Cookbook's Claude API cost optimization notebook, which is why live execution is best saved for trying different inputs. Anyone who does run it first writes their key to a `.env` file:

```
ANTHROPIC_API_KEY=your-anthropic-api-key
```

Next comes `%pip install --upgrade anthropic matplotlib pillow python-dotenv`. Calling `load_dotenv()` and then `client = anthropic.Anthropic()` finishes the setup with an Anthropic Python SDK client.